How an injury happened is recorded by ICD-10-CM external-cause codes, V00–Y99, yet an outpatient claim normally rests on the injury code alone. Unless the setting or the payer specifically calls for external-cause reporting, those codes are omitted. That is the instruction in the icd10-cm-skill of Anthropic's Claude for Healthcare plugin, which states that such codes are rare on outpatient claims and that most payers do not require them.